A woman who records interviews for a local history project taped a conversation with a retired ferry captain in a busy café. Clattering cups and street traffic sit behind every sentence, and she wants a version where his words are easier to follow. The recording is already stored in her MegaScenes library, where she keeps her audio and video files.

Voice Cleaner, a plugin listed in the Claude marketplace, is made for this job. According to its listing, it takes an audio or video file from the user's MegaScenes library, removes background noise from the speech, and saves the cleaned copy back to that same library. Her café interview is an audio file with speech under noise, so it fits. She would run Voice Cleaner on it and then find the cleaned copy in her MegaScenes library.